**Q: Our company thinks in departments. What would custom roles that follow the org chart look like in Claude Enterprise?**

Use the department-based pattern: create one custom role for each department, then assign each department's group to the matching role. A typical layout has three roles. "Engineering" gets chat, Cowork, Claude Code, and code execution. "Research" gets chat, web search, memory, and projects. "Business" is limited to chat, web search, and projects. Notice that chat appears in each list. Members on custom roles don't inherit organization-enabled capabilities automatically, so everything a department needs must be granted explicitly. On a dual-seat Enterprise plan, an engineer on a Chat-only seat still can't use Claude Code, even with the "Engineering" role.